**Q: Where was the text from SEP-2085 supposed to land once it was accepted? Is there code for it?**

The implementation it described was a documentation edit. SEP-2085, the Model Context Protocol governance proposal created on 2025-12-05, said that upon acceptance two new sections, Succession and Amendment, would be added to the governance file `docs/community/governance.mdx`. It also fixed their position: after the "Lead Maintainers (BDFL)" section and before the "Decision Process" section. Succession covers replacing a Lead Maintainer who leaves, and Amendment covers changing the governance structure. Since the SEP is Final and kept as a historical record, that placement is the plan as accepted and may not reflect later changes.